**If I give the Claude API a PDF, does it only pull out the text? My reports are full of visuals.**

It handles both. PDF support in the Claude API processes a PDF so that Claude can analyze the text and the visual content within the document, so the non-text parts of your reports are included in the analysis.

For history, the feature first shipped on November 1, 2024, for use with the new (upgraded) Claude Sonnet 3.5. Anthropic extended it to all Claude Sonnet 3.5 models on November 13, 2024, and dropped the beta header requirement on December 17, 2024. Since February 27, 2025, the Messages API also lets you reference a PDF directly through a URL instead of base64-encoding it.